Whatever comes back from Claude gets printed on the placard: that is how a Rust tool for an aquarium's exhibit signs has worked so far. The developer wants it to tell a finished text from a declined or unfinished one before anything reaches the printer.

The Claude API states why a reply ended. In the Rust SDK (the `anthropic` crate, in beta), the response's `stop_reason` field holds it as an optional `StopReason`, so a `match` separates the cases:

```rust
use anthropic::types::messages::StopReason;

match message.stop_reason {
    Some(StopReason::Refusal) => eprintln!("Refused: {:?}", message.stop_details),
    Some(StopReason::MaxTokens) => eprintln!("Cut off: raise max_tokens"),
    _ => println!("{}", message.text()),
}
```

Here `message` is the result of `client.messages().create(...)`. A refusal logs `stop_details`, a truncated reply logs a reminder about the token limit, and only the last arm outputs the text.